Claude for Financial Advisors was designed by Anthropic so that the advisor stays in control, with approval required on critical tasks. Claude prepares briefs, summaries and draft analyses for advisor review. Administrative actions, such as CRM updates or draft client communications, are staged for the advisor's review and approval. Investment recommendations, client communications, compliance determinations and other regulated activities remain subject to human review and approval.